**Q: What does an actual Claude Tag network rule look like? An example would help.**

A network rule of a Claude Tag Bundle is a Bundle Domain. The sample returned by the Claude API's beta Get Bundle Domain endpoint is an allow rule. Its `action`, `match` and `read_only` fields are:

```json
"action": {"type": "allow"},
"match": {
  "condition": null,
  "hosts": ["example.com"],
  "methods": ["GET", "HEAD", "OPTIONS"],
  "path_patterns": ["^/docs(/|$)"],
  "ports": [443]
},
"read_only": false
```

So the sample names one host, `example.com`, three HTTP methods, one path pattern, `^/docs(/|$)`, and port 443. Its `condition` is `null` and its `read_only` value is `false`.